**Before and after: removing the "please continue" message**

A news digest script calls `claude-opus-5-6` through the Claude Messages API with the Anthropic Python SDK. It uses web search, a server tool that the API runs, and it does not enable Resumable Messages (beta). When the server-side loop reaches its iteration limit, the response arrives with `stop_reason` equal to `pause_turn`.

*Before:*

```python
if response.stop_reason == "pause_turn":
    messages = [
        {"role": "user", "content": "Search for latest AI news"},
        {"role": "assistant", "content": response.content},
        {"role": "user", "content": "Please continue."},
    ]
    continuation = client.messages.create(
        model="claude-opus-5-6", max_tokens=4096, messages=messages
    )
```

Two things depart from the procedure for completing a paused turn. A user message follows the `assistant` message, and the request has dropped `tools`.

*After:*

```python
if response.stop_reason == "pause_turn":
    messages = [
        {"role": "user", "content": "Search for latest AI news"},
        {"role": "assistant", "content": response.content},
    ]
    continuation = client.messages.create(
        model="claude-opus-5-6",
        max_tokens=4096,
        messages=messages,
        tools=[{"type": "web_search_20250305", "name": "web_search"}],
    )
```

The corrected request holds the original prompt, then the paused `content` exactly as received, and nothing after it. Its `tools` are the ones that the first call declared.

The fixed snippet covers one pause and sends no container ID. An agent loop built on server tools needs more: it should check the stop reason of `continuation` as well, because pauses can repeat, and it should pass the container ID back whenever a response includes a `container`.

If the script later turns on Resumable Messages, this branch changes again, since a paused response is then continued with its resumption token.